**One list for all of your Claude Code sessions**

Someone with several Claude Code sessions going at once needs to see which are working, which are stuck until they respond, and which are done. On May 11, 2026, version 2.1.139 put all three kinds on a single screen. That screen was named agent view, it shipped as a Research Preview, and typing `claude agents` in the terminal was how to get started with it.